Which request was answered, what kind was it, and how did it end? For members' requests for admin action, the Claude Compliance API activity feed at `GET /v1/compliance/activities` answers with three fields. A tagged ID of the form `adrq_...` identifies the request and is stored in `admin_request_id`. A string such as `"role_upgrade"` gives the kind and is stored in `request_type`. The outcome, one of `"approved"`, `"dismissed"` or `"unspecified"`, is stored in `decision`. All three appear on the `admin_request_resolved` activity.